**Searching for a science lesson by its title alone**

With nothing but a title to go on, Claude searches the Learning Commons Knowledge Graph for an OpenSciEd lesson using the title's distinctive content words. Numbers for grade, unit and lesson are left out of the search string, and the closest match is listed first among the results. The parameter takes this form:

```
lessonName="<words from the lesson title>"
```

It is one of the modes of `find_curriculum_lessons`, called with `author="OpenSciEd"`, and the `k12-lesson-differentiation` skill in anthropics/k12-teacher-skills assigns it to lessons with a known title and no known position.